At a recipe publisher, Priya's Claude API pipeline has one step that writes a recipe card and another that reviews it. Rejected cards land in a folder, where an editor rewrites them by hand.

Her pipeline lacks the loop from the evaluator-optimizer workflow pattern. In this pattern a producer takes input and creates output, and a grader evaluates the output against some criteria. If the grader doesn't accept the output, feedback goes back to the producer for improvement, and the cycle repeats until the grader accepts it. Priya changes her code so that a rejection sends the reviewer's feedback to the writing step. The writing step submits an improved card, and the reviewing step grades it again. A card becomes final output once the grader has accepted it.